**Worked example: a location widget in Claude for iOS**

Priya has the Max plan, one of the three (Pro, Max, and Ultra) where custom Home Screen widgets are in beta. In a chat on her iPhone, she asks Claude for a widget that uses her location together with an outside website.

She adds it like any other widget and taps "Allow." iOS asks for location access once for Claude widgets, so the request may appear on one of her widgets that doesn't use location. Her Claude app had no location access yet, so iOS asks for that too. Had the widget shown "Tap to use location," "Turn on location," or "Allow location for widgets," she would have tapped that message.

The widget can now send her location to Claude and to the sites she allowed, even with the app closed. By default, that location is rounded to about one kilometer. Two switches change the behavior:

- **Exact location**, on the widget's page, gives the widget her exact position.
- **Update when you move** updates the widget as she travels. iOS then asks to always allow location. The setting applies to all her location widgets and permits background location access, and she can change the permission at any time in iOS Settings.

Priya opens the Claude app at least once a week. After about seven days without the app, a location widget can stop getting new content and say "Update in Claude," and it stops reading location after seven days.

When she is finished with the widget, she deletes it, which is how access to websites or location is taken back. Turning off location for Claude in iOS Settings stops new location readings.